Quickchat AI is a plugin listed in the Claude marketplace. According to its listing, it lets a user build a customer support AI Agent, starting from the user's own website. Once the agent is built, the user can try it with a real customer question, and the plugin can then put it live on the site or on other channels such as WhatsApp, Slack or email.